An analyst at an investment firm is comparing two similar software companies, one running on old systems and one that has rebuilt them. He wonders whether the way a company's software is structured has any bearing on what the business is worth.

Anthropic's Code Modernization Playbook cites the Harvard Business Review on this question. As the playbook reports it, the Harvard Business Review argues that modern architectures increase company valuations by reducing technical risks. The stated mechanism is risk: a modern architecture lowers technical risk, and that reduction raises the valuation.

In his notes, the analyst should record this as an argument made by the Harvard Business Review and relayed by the playbook. It appears in the playbook's discussion of financial impact, next to a Deloitte study suggesting a 14% higher market value for companies that embrace digital transformation initiatives like code modernization compared with those that don't.